Getting every teammate's Claude Code changes reviewed by the same automatic steps does not require each person to remember to request a check. One developer builds a verification skill, a folder with a `SKILL.md` file that describes how finished work is checked, and checks it into the project. The location that shares it with the entire team is the project's `.claude/skills` directory.